**Some of our sessions have grown huge since the upgrade. Will they survive a rollback of self-hosted Claude Managed Agents?**

A session that has outgrown the old release's limits ends permanently at its next turn, so copy your current limits into the old files. For server memory, repeat whatever limit the server has now: in `server.resources.limits.memory` on Kubernetes, or on the server's service in the old `docker-compose.yml` with Docker Compose. For session size, copy the value of `limits.max_event_read_bytes` or `limits.max_model_request_bytes` if you raised it. There is an exception for 0.16.x and earlier: leave those two session size settings out, because those releases don't start with either one.